A cloud environment in Claude Managed Agents (beta) is a sandbox that Anthropic secures. The alternative, a self-hosted sandbox, is secured by you, which makes both isolation and hardening your job, and it does not offer environment variable credentials. Two things stay the same whichever you pick: the compliance coverage of Managed Agents and the length of time it keeps session history.